`BetaOrganizationTunnel` is the object returned by Get Tunnel, the deprecated Admin API endpoint `GET /v1/organizations/tunnels/{tunnel_id}`, and it represents the single MCP tunnel that was requested. The example 200 response contains seven fields: `id`, `archived_at`, `created_at`, `display_name`, `domain`, `type` and `workspace_id`. Anthropic will remove this endpoint after a migration window, and new integrations should use `/v1/tunnels` on the Claude API.